**Greens, golds and retro-futuristic type as a fixed theme**

Warm, optimistic palettes of greens, golds and earth tones, organic shapes mixed with technical elements, nature-inspired patterns and textures, a bright and hopeful atmosphere, and retro-futuristic typography together define one frontend theme. The Claude Cookbook frontend aesthetics guide (October 21, 2025) uses these five traits to show how a system-prompt addition can hold Claude to a single aesthetic. They sit between `<always_use_solarpunk_theme>` tags, and the theme they describe is Solarpunk.